**Q: As far as I remember, the only way onto the Claude API is to put money into the Console first, even for people with a paid Claude plan. Is that correct?**

That's not true for every plan. Buying credits on the Claude Console's Billing page (`platform.claude.com/spending/billing`, $5 USD minimum) is one route, but subscribers to Claude Max, Ultra, or Team have a second one. Those three plans include monthly API credits, and a subscriber can claim them to start using the Claude API instead of purchasing credits. The credits come from the plan, not from the API account: the Claude API itself has no free tier, and a new account carries no free credits of its own.